The `thinking` field on Claude Sonnet 5.6 rejects two types: `"disabled"` and `"between_tools"`. Either one returns a 400 error, whichever effort level the request uses. Developers who ran an earlier model with thinking off should drop the field (`Thinking` in C# and Go) and begin at `low` effort, as in this Python request:

```python
client = anthropic.Anthropic()

response = client.messages.create(
    model="claude-sonnet-5-6",
    max_tokens=4096,
    messages=[{"role": "user", "content": "Summarize the benefits of unit tests"}],
    output_config={"effort": "low"},
)
```